**New to this: is there a switch for what the Claude API does when old thinking no longer matches my conversation?**

There is, in beta. Models with preserved thinking, such as Claude Opus 5.6, run a prefix check: a thinking block you send back fails if `system`, `tools`, or an earlier message changed after Claude produced it. Send the beta header `thinking-binding-controls-2026-08-01` and you get two additions. On the request side, the setting `thinking.block_binding.prefix_mismatch_behavior` picks what happens to a failing block; its values are `"error"` and `"drop_block"`. On the response side, you get an `input_transformations` array. You can also send the header alone and leave the setting unset, which gives you the array for logging.